**Question: I was told interrupting something idle is pointless. So how do I kick a self-hosted session that went `idle` after the worker choked on mounting a memory store?**

Interrupt it anyway, because this case is an exception. In Claude Managed Agents (beta), a `user.interrupt` against a thread idle with `end_turn` or `budget_reached` is a no-op. But when a session runs on a self-hosted environment and its worker fails the work item it claimed, as with your memory-store mount error, the session sits `idle` and an interrupt re-queues the work. The next worker claim retries it. In Python:

```python
client.beta.sessions.events.send(
    session.id,
    events=[{"type": "user.interrupt"}],
)
```

In a multiagent session, remember that this form, without `session_thread_id`, interrupts all non-archived threads.